**Q: Skill IDs always start with `skill_` and have a fixed length, right? I was going to validate them with a regex before calling the Claude API's `GET /v1/skills/{skill_id}`.**

That assumption isn't safe. The beta Get Skill endpoint takes a single path parameter, `skill_id`, which is a string that uniquely identifies the skill. An example ID is `skill_01JAbcdefghijklmnopqrstuvw`, but the format and length of skill IDs may change over time. A regex built on today's prefix or character count could later reject valid IDs. Treat the value as an opaque string and place it in the URL path unchanged, as in `https://api.anthropic.com/v1/skills/$SKILL_ID`. No other path parameter is involved.